Warehouse robots at a garden nursery take orders from an agent on Claude Opus 5.5. The developer declared a single tool that accepts an operation name, and the system prompt enumerates the operations available. When a new seed-sorting operation comes online mid-shift, the list in the prompt is regenerated.

The `tools` array never changes in this dispatcher design, which makes the problem easy to miss. Opus 5.5 has preserved thinking, and the Claude API binds every `thinking` block to the top-level `system` prompt as well. Adding or removing a named operation edits that prompt and invalidates the earlier reasoning.

The fix is to freeze the prompt and announce each change in a newly appended message, along these lines:

```text
You can now call sort_seeds.
```

Removals are announced the same way, in an appended message.